A tester's script fails inside an OpenShell sandbox, and the error it prints says too little about which connection was blocked. The sandbox-local policy API at `http://policy.local` keeps the recent history, as NVIDIA's OpenShell Policy Advisor guide (v0.1.2) describes:

```
GET http://policy.local/v1/denials?last=10
```

This returns the most recent network and L7 (application-layer) denials seen by that sandbox, newest first. The entries are raw shorthand log lines. Each line carries the timestamp, class, severity, action, host/port, binary and policy name, and denied events add a short reason. The guide says to read the lines directly, since there is no need to parse them into structured fields. In its workflow, the agent fetches recent denials when the body of the denial response is incomplete.